A developer runs a code review bot that kicks off a 228-test suite. The suite takes a long time, and `test_login` fails halfway through. She wants Claude to hear about the failure now, while the remaining tests keep going.

On Claude Platform, an async tool call can receive a progress update. This is a late result (a result sent after the call's first one) whose `status` is `running`, so it delivers output while the work continues:

```json
{
  "type": "tool_result",
  "tool_use_id": "toolu_01",
  "content": "Job 12: 120 of 228 tests done so far. FAILED test_login",
  "status": "running"
}
```

The `content` should state that the work is still running, as "so far" does here. It repeats the job ID, and everything else in it should be output that the bot hasn't already sent. Her next update therefore leaves out the `test_login` failure.